An invoice-reading service built on Claude through Amazon Bedrock is sorting through its signed contracts before applying to offer customer-controlled storage. The founder remembers a Business Associate Agreement (BAA) in the folder but can't recall which vendor countersigned it.

The other party matters, because Enterprise Frontier Safeguards (EFS) on Amazon Bedrock treats the two cases differently:

- **A BAA with the cloud provider** grants no permission to use EFS for protected health information (PHI). Traffic that includes PHI must stay off EFS even with that agreement in place.
- **A BAA with Anthropic** means that EFS is not currently available for the company's organization on this platform.

If the contract names Anthropic, the plan to offer EFS on Amazon Bedrock can't go ahead at present. If it names the cloud provider, the founder still has to keep any traffic containing PHI away from EFS.